**Custom** is the **Provider** value to choose in the Claude Console's OpenTelemetry destination form when your observability platform isn't in the list. For a platform that is listed, select it by name instead. The Console then asks for that platform's details, such as an API key, in place of three fields: **OTLP endpoint URL**, **Request headers**, and **Traces endpoint URL**.